**Speed or breadth: comparing views of CoCounsel's value**

CoCounsel is the AI platform of Thomson Reuters, a large legal-industry company in North America, and it helps legal and tax professionals synthesize expert knowledge and advise clients comprehensively. Thomson Reuters uses Claude in Amazon Bedrock as part of its strategy to power it. In Anthropic's case study, the company's CTO and three customers describe what the tools are worth, and they stress different things.

| Speaker | Role | Emphasis | Words |
|---|---|---|---|
| Joel Hron | CTO, Thomson Reuters | Completeness | "We're not just providing faster information access—we're delivering a more complete and comprehensive view of all sides of an issue." |
| Greg Siskind | Founder, Siskind Susser PC | Delegation | "It's like having an associate lawyer ready to take on an endless number of delegated tasks and deliver it all in minutes." |
| Pete Mayolo | Owner and President, Mayolo and Associates | Time saved | "I can easily see it cutting the time in half, maybe even more" |
| Colin Calvert | Partner, Fisher Phillips | Role in the firm | "CoCounsel will become a foundational tool for our firm." |

The customers speak largely about efficiency. Siskind points to turnaround in minutes, Mayolo anticipates halving the time, and Calvert adds that the tool frees more of his time for higher-level, more strategic work.

Hron places the value in breadth as well as speed. The case study spells out what that breadth means for each profession: tax professionals gain multiple perspectives on complex issues, and lawyers gain deeper insights for contract negotiations and legal strategy.